**Handover memo: moving our Ruby integration with Claude between platforms**

You are inheriting a service built on the Anthropic Ruby SDK. It may need to run on any of three platforms, and these notes list what each move involves.

**Today: Claude Models on Google Cloud (Google managed).** The class is `Anthropic::VertexClient`. Keep `googleauth` in the `Gemfile`, since this client requires that gem.

**Candidate: Claude Platform on AWS.** Ruby support is available in beta. The class, `Anthropic::AWSClient`, already comes with the main `anthropic` gem, so the dependency to add is `aws-sdk-core`. Provide the workspace ID either as `workspace_id:` in the constructor or through the `ANTHROPIC_AWS_WORKSPACE_ID` environment variable.

**Candidate: Microsoft Foundry.** `Anthropic::FoundryClient` is also part of the main gem. You have three ways to set it up:

- Pass `resource:` and `api_key:` to the constructor.
- Pass `resource:` and `azure_ad_token_provider:` to use Microsoft Entra ID.
- Set `ANTHROPIC_FOUNDRY_RESOURCE` and `ANTHROPIC_FOUNDRY_API_KEY` in the environment.

**A separate decision: the gem's major version.** Every Claude API request uses an API version, and this SDK selects the one that was current when its major version was released. You adopt a new API version by upgrading to a new major version of the gem. The first release to use `2026-10-21` is 2.0.0. I suggest shipping a platform move and a major upgrade as two changes, so that each can be tested alone.